Months ago, a laundry service's first attempt to connect Claude to its route planner failed during setup. The cluster is now being cleared, the release is uninstalled, and pods from that failed attempt still show up in the namespace.

When a failed setup Job or its pods remain after removing a Helm install of a Claude Enterprise MCP tunnel, one command removes the Job and its objects:

```bash
kubectl delete job,sa,role,rolebinding,netpol -n mcp-tunnel \
  --field-selector metadata.name=mcp-tunnel-setup
```

The field selector limits the deletion to objects named `mcp-tunnel-setup`. Run it with the departing install's own cluster context, and use the install's name in place of `mcp-tunnel` if it has another one. Afterwards, `kubectl -n mcp-tunnel get pods,secrets` should show nothing from this install, apart from any renewal pods that stay on Argo CD.